**Who runs the loop? Three arrangements for tool use with Claude**

An agentic loop is the repeating cycle in which Claude calls a tool, the tool runs, and the result goes back to Claude. Claude Platform lets three different parties own that cycle.

In the first arrangement, the developer's code owns it. This is the manual loop. The application parses `tool_use` blocks from Claude's response, formats `tool_result` responses, and handles errors with `is_error`. It suits cases that need human-in-the-loop approval, custom logging or conditional execution.

In the second arrangement, the SDK owns it. The tool runner, used with the Messages API, takes over the agentic loop, error wrapping and type safety. It ships in the Python, TypeScript, C#, Go, Java, PHP and Ruby SDKs.

In the third arrangement, a Managed Agents session owns it. The session itself runs the agent loop, so the SDK's job is narrower: a session tool runner runs the developer's tools for the session's custom tool calls. The session tool runner exists in the Python, TypeScript and Go SDKs. Despite the similar name, it does not drive the loop.

| Arrangement | Loop owner |
| --- | --- |
| Manual loop | Application code |
| Tool runner with the Messages API | SDK tool runner |
| Session tool runner with Managed Agents | The session |

Developers on the Claude API or Claude Platform on AWS can use the tool runner with either the Messages API or Managed Agents, for all models. Both options are beta, because no model offers the tool runner as generally available.